The RainFocus connector's Claude marketplace listing shows three tools whose names begin with `post_`:

```
post_room_store
post_sessionTime_store
post_session_store
```

They appear alongside 21 tools whose names begin with `get_`. The connector gives Claude access to event data on RainFocus, a platform for event marketing and management, and its listing notes that a RainFocus admin enables write actions tool by tool.